`web_search_20260209` is the version of Claude's web search tool that added dynamic filtering. With it, the model writes and runs code that filters search results before they enter the context window, which lowers token use on search-heavy requests. Claude 4.6 and later models and Claude Mythos Preview can use the feature. Because of dynamic filtering, this version and its successors are not eligible by default for Legacy ZDR, EFS ZDR (ZDR stands for Zero Data Retention) or HIPAA readiness.